Neither output file of a hillclimb eval report build on Claude Platform, `state.json` or `report.html`, receives the adapter's top-level diagnostics. The reason is their content, which can include filesystem error text and absolute paths. The adapter's `load()` hands them over in memory, and `build-report.mjs` removes them before writing, printing them only to stderr under `--check`. The three fields treated this way are the string arrays `warnings` and `errors` and the object array `trace_stats`.